Diego runs Claude Code in a Docker container started with `--network none`, which cuts it off from external networks. A proxy runs on the host, and he mounted its Unix socket:

```bash
docker run \
  --network none \
  -v /var/run/proxy.sock:/var/run/proxy.sock:ro \
  agent-image
```

He then pointed `ANTHROPIC_BASE_URL` at a port on `localhost`, yet no requests arrive at the proxy.

One link is missing. When `ANTHROPIC_BASE_URL` or `HTTP_PROXY` points at a port on `localhost` in this setup, that port has to be relayed inside the container to the mounted socket. Diego sets up a relay within the container from that `localhost` port to `/var/run/proxy.sock`. Traffic can then travel from Claude Code to the port, through the socket, and on to the host proxy, which is the container's route to other hosts.